Pinned plugins in the Claude Plugins API, those whose served version was fixed through `served_version_id`, need two steps to repair an incomplete skill registration with claude.ai. First, upload the files as a new version. Second, set `served_version_id` to that new version. Shortcuts do not work while the pin is in place: an upload by itself registers nothing, and neither does setting the field to the version that is already served.